**On other apps we've always embedded user and password in the proxy address. Same approach for a Claude Enterprise MCP tunnel deployed with Helm?**

Not here. On Helm, keep credentials out of the `HTTPS_PROXY` address, because the value gets stored in two places: the pod spec and the Helm history. A password inside the URL would be saved in both.

When the forward proxy, meaning your network's outbound HTTP proxy, requires credentials, the preferred route is a rule on the proxy that lets the tunnel stack through without them. Ask your network team for that rule, then use a plain address in `values.yaml`:

```yaml
- {name: HTTPS_PROXY, value: "http://proxy.example.corp:3128"}
```